`--check-integrations` is an argument of the legal-clinic cold-start-interview skill, the law school clinic setup in Anthropic's claude-for-legal repository. It re-runs only the integration-availability check from Part 0, the interview's opening stage, which looks at Clio and document storage. The result updates `## Available integrations` in the clinic's CLAUDE.md. The role, ethical preconditions, supervision style and practice-area templates are left untouched. It is meant to be used after adding or removing an MCP connector.